**We haven't hooked up our contract system or email. Will vendor-check in Anthropic's legal plugin just hand me a thin report without telling me why?**

No. When key systems are not connected via MCP, the vendor-check skill in Anthropic's Legal Productivity Plugin tells Claude to note the gap. With no CLM (Contract Lifecycle Management system), Claude is to suggest checking the CLM manually and report what other systems turned up. With no email, it is to suggest searching your mail for "[vendor name] agreement" or "[vendor name] NDA". The skill requires a clear statement of which sources were checked and which were not, so you know how complete the report is. If no agreements turn up in any connected system, Claude is told to say so and ask whether you store them elsewhere.